To tell Anthropic's Admin API which API key you want information about, put the key's ID, a string like `apikey_01BcDeFgHjKmNpQrStUvWxYz`, at the end of the URL `/v1/organizations/api_keys/`. That value is the path parameter named `api_key_id`, the only path parameter that Retrieve API Key takes. A request may also carry a version string such as `2026-10-21` in a header, which is optional and is named `anthropic-version`. An Admin API key is needed for the GET request.